Set up the task, create and refine, then run a final check: this three-stage pattern applies whether an educator is making a knowledge check quiz, an interactive in-class exercise, a study/revision guide or a lecture slide deck with AI. Completing all four is not required, since at least one is enough. The pattern and the four choices make up the learning-materials exercise in Lesson 4 of AI Fluency for Educators, a Claude Academy course.